In tres-report-analyzer, a skill of the TRES Finance plugin for Claude Code, tab names are the primary signal for deciding which TRES report an uploaded XLSX file contains. The skill also covers the case where that decision cannot be made: its instruction to Claude is to tell the user that the report type was not identified and to ask them to confirm which report it is.